**What credentials do I need before I run the Claude Managed Agents examples for the Anthropic Terraform provider?**

For almost all of them, you need an API key or a profile for the target workspace, meaning the workspace where the resources will be created. That applies to `quickstart`, `scheduled-deployment`, `coding-agent`, `multi-agent-team` and `multiple-identities`, all under `examples/managed-agents/` in the `anthropics/terraform-provider-anthropic` repository. The single exception is `bedrock`, which creates its resources on Amazon Bedrock and needs AWS credentials instead. The organization examples in the same repository have different requirements, calling for an `org:admin` profile or, for the organization `quickstart`, an Admin API key as an alternative.